An account manager at a survey-analysis company remembers a phone call in which a retail client "sounded like it qualified," and asks engineering to flag that client for Anthropic's added protections. Nothing from the call was written down.

On Claude Platform, the flag is the eligibility mark on the customer's user profile for Enterprise Frontier Safeguards (EFS), and it carries two statements. By marking, the platform tells Anthropic that it established the customer's eligibility as the EFS terms require, and that it holds the required records. Anthropic might audit those records.

The company therefore does the work first: it confirms a direct agreement with the client, applies any criteria that Anthropic approved in writing, matches the client against Anthropic's eligibility list, and keeps the records that the terms call for. The mark comes after that.